Late in a very long session with a worldbuilding notebook app, Claude's reply stops partway, even though the writer's last message was a single sentence. The developer had pictured each exchange as independent.

A standard Claude API conversation accumulates. Every turn has an input phase, made of all previous conversation history plus the current user message, and an output phase, whose response becomes part of the next turn's input. Turn 3 thus carries two earlier user messages and two earlier responses along with the new message. Previous turns are preserved completely.

History and new output share one context window, up to 1M tokens depending on the model, so a growing conversation eventually nears the limit, which can cut off a turn's output. The developer should watch the `usage` field of each response and use server-side compaction, the primary strategy for long-running conversations.